**Is swapping one GCS bucket for another under EFS something I can just go ahead and do?**

Talk to your Anthropic account team first. Anthropic limits the number of buckets, so if your customer-owned storage for Enterprise Frontier Safeguards (EFS, in beta) is on Google Cloud Storage, that conversation comes before any move to a new bucket. The limit matters in one other case too: moving workspaces from an Amazon S3 bucket to a Google Cloud Storage bucket also starts with the account team. Once no workspace uses your old bucket, it shows as **Draining** under **Storage destinations** in the Claude Console, and you should keep that bucket and Anthropic's access to it.